**Q: I'm writing my first Claude Code mod and want the user to type a short title into my pane. What do I draw, and how do I know when they're done?**

Use the `Input` element. A mod builds its interface from elements, and `Input` is the text field. By default it holds a single line, and when the user presses Enter it runs the callback you pass as `onSubmit`:

```javascript
const noop = () => {}

Input({
  key: 'title',
  label: 'Title',
  placeholder: 'Type a title and press Enter',
  value: '',
  submitLabel: 'save',
  onSubmit: noop,
})
```

Here `noop` is an empty function standing in for your own handler, so replace it with the code that should run. You get `Input` from `$.ui.resolve(e)` inside your `ui.render` handler. Typed letters reach the field only once it has the focus.